Authors account for four of the 13 tool names in one Claude marketplace connector: `get_author_context`, `get_author_directions`, `get_author_neighbors` and `get_author_papers`. Institutions account for two, `get_institution_authors` and `get_institution_context`, while `get_direction` and `get_direction_papers` are named for research directions. The remaining five are `get_venue_context`, `get_paper`, `get_resource`, `get_hypothesis` and `search_lacuna`. Together they form the tool set of Lacuna Research, a connector for searching machine learning and AI literature.